**What the Claude Office add-in's role may do in Bedrock**

To run Claude through AWS Bedrock, the Claude Office add-in's role needs permission to invoke models. The setup grants it on two resource patterns: `arn:aws:bedrock:*::foundation-model/anthropic.*` for foundation models, and `arn:aws:bedrock:*:<account>:inference-profile/us.anthropic.*` for inference profiles in the organization's account. The permitted actions are `bedrock:InvokeModelWithResponseStream` and `bedrock:InvokeModel`. These permissions reach the `ClaudeBedrockAccess` role through `aws iam put-role-policy`, in a policy named `BedrockInvoke`.